`allowed_domains` and `blocked_domains` entries for the Claude Managed Agents web tools reach downward through subdomains but never upward or sideways. Listing `example.com` also covers `docs.example.com`. Listing `docs.example.com` covers neither the parent `example.com` nor the sibling `api.example.com`. The `www.` prefix gets no special handling and counts as a normal subdomain, so the bare domain is the entry that covers a site both with and without it.

```json
{
  "type": "web_search",
  "name": "web_search",
  "enabled": true,
  "allowed_domains": ["docs.example.com"]
}
```

This entry leaves `api.example.com` outside the list.